**Q:** I assumed paying Cody users mostly stuck with their old model when Claude 3 arrived. True?

**A:** The reported figure points the other way. According to Anthropic's case study on Sourcegraph, roughly 55 percent of Cody Pro users switched their default model to the new Claude 3 models in the month following the launch. Cody is Sourcegraph's AI coding assistant, and it lets developers select the large language model that powers its features. The 55 percent is Sourcegraph's own observation, it is approximate, and it covers Cody Pro users over that one month.